**The config applied without complaint and the Owner clicked Add. How do I know the new server actually works through the tunnel?**

Make a tool call. On a Claude Enterprise MCP tunnel, testing the tunnel with a tool call is how you confirm that a new route works. It comes last, after both halves are in place: the route, which maps a name to the MCP server's internal URL and has been applied to the running tunnel stack, and the custom connector, which an Owner or Primary Owner added in claude.ai under **Organization settings > Connectors**.